**Exclusions and Nit caps don't work from a skill**

An included skill can't exclude findings or cap Nits in Claude Code's Code Review. Nit is the severity below Important, used for things like style or naming suggestions. Code Review doesn't accept the text of a `SKILL.md` included from `REVIEW.md` as the reason for either action. Put such instructions in the root `REVIEW.md` or in a file beside it, and keep `REVIEW.md` on a protected default branch, where exclusions and caps from the root file are honored.